# Decision guide: choosing a Claude Analytics API endpoint for connectors, plugins and skills

The Claude API's organization Analytics endpoints report connectors, plugins and skills separately, each at its own path. The question being asked determines which GET request to send.

**If the question is about connectors**, use Get Connector Usage. It returns usage for each connector on a given day, and the results come with cursor-based pagination.

```
GET /v1/organizations/analytics/connectors
```

**If the question is about plugins**, use Get Plugin Usage. This endpoint covers two kinds of activity for each plugin on a given day, installs and invocations, and it is paginated. An install count and an invocation count answer different questions, and both kinds of usage are reported here.

```
GET /v1/organizations/analytics/plugins
```

**If the question is about skills**, use Get Skill Usage. Its results are per skill, for a given day, with cursor-based pagination.

```
GET /v1/organizations/analytics/skills
```

**If the question is about the organization overall across several days**, none of those three fits, because each reports on a given day and on one kind of item. Get Activity Summaries takes the wider view and returns organization-wide activity summaries for a date range.

```
GET /v1/organizations/analytics/summaries
```

An administrator who wants to know which plugins were installed and invoked on one Tuesday would therefore call the plugins path, while an administrator who wants the organization's activity picture for a whole month would call the summaries path.